Reading through every address in your settings can prevent a failed start on self-hosted Claude Managed Agents 0.20.0. Coming from 0.16.0 or earlier, find any `@` that follows the host. The identity provider must supply an `@`-free address for `issuer_url`, whereas `%40` is the fix in `ANTHROPIC_BASE_URL`, the AWS endpoint, or a credential profile's `base_url`. Coming from 0.17.0 or earlier, find unencrypted schemes too. Neither the `issuer_url` nor the secret manager address, variables such as `AWS_ENDPOINT_URL` included, may begin with `http://`, so switch them to `https://`.